Mei teaches secondary school chemistry and prepares a handout, a grade sheet and a slide deck for each unit, all in Google's office apps. Her routine is to ask Claude for better wording or a corrected table, copy the answer, switch tabs and paste it into the file. By the third revision she has lost track of which version is current.

Claude's Google Workspace connectors suit this work. Connectors link Claude to outside services, and the Google Workspace ones can be used to edit Google Docs, Sheets, and Slides live. Mei's handout in Docs, her grades in Sheets and her deck in Slides are the three file types covered.

The Claude support article "Use Google Workspace connectors" covers this live editing, at https://support.claude.com/en/articles/10166901-use-google-workspace-connectors. The Google Calendar connector serves a different purpose, which is meetings, availability and events.